What the application sends right after a custom tool call, not the tool's definition, determines how the Messages API treats that call. If the immediate answer to a build call is a `tool_result` with `status: "running"`, the call stays open on Claude Opus 4.8 and newer models. It counts as running for as long as `messages` lacks its final result, even when the build has already completed, because the API reads call state only from the conversation. A call whose first result is a running result is known as an async call.